A bug report lands on the developer of a fitness app's coding agent: "Lead still idles during delegation." She had rebuilt the harness so that Claude Fable 5.1, the lead agent, could continue while its subagents, the helpers it delegates to, were running. The start tool returns immediately, results arrive in later `user` messages, and a separate wait tool exists. The attached log shows the lead calling that wait tool straight away.

Such a log does not show a defect. Claude Fable 5.1 still often waits for its subagents even when it is free to proceed. On coding tasks the improvement is a lower average time to completion, at similar quality, token usage, and cost, and it comes from the runs in which the lead picks up other work. She should compare average completion time across many tasks rather than judge from one log.